**How do I tell a self-hosted agent what "done" looks like?**

*On hosted Claude Managed Agents I define a session outcome for each job, such as migrating a test suite. I copied that code to our self-hosted server, and the call fails with a 400. Is my payload malformed?*

The feature itself is missing. Session outcomes aren't available on a self-hosted Claude Managed Agents server, and defining one returns a `400` error, so adjusting the payload won't help.

Describe the task in a `user.message` event instead. For the test suite migration, write what you want done in the text of that message and send it to the session. Then drop the outcome call from the code path that targets your server.